Every morning, a data engineer named Wen pastes Claude's test responses from Amazon Bedrock into a JSON validator by hand, then searches each one for phrases that his team has banned from the product's copy.

Both chores belong in a code grader, the kind of prompt evaluation grader that checks model output programmatically with custom logic. Claude Academy's Claude with Amazon Bedrock course explains that a code grader can implement any programmatic check. Common uses are:

- checking output length
- verifying that the output does or doesn't have certain words
- validating JSON, Python or regex syntax
- computing readability scores

Wen can write one check that tests whether a response is valid JSON and another that looks for the banned phrases. There is only one requirement: the code must return some measurable signal when it runs.